A tutoring app lets students fire off several short messages in a row. Tomás, its developer, noticed that Claude sometimes answered three merged messages with one reply, and his interface marked only one as answered while the other two kept spinning. The app uses the Claude Agent SDK for TypeScript, and version 0.3.259 added the field he needs: `user_message_uuids`. It sits beside the singular `user_message_uuid` on a turn's first reply frame and on the turn's result, and it lists every user message that the turn answered. A reply to several merged messages can therefore be matched to each of them. Tomás upgrades to 0.3.259 or later, reads `user_message_uuids` from the first reply frame or the result, and clears the pending state for every message in the list.